**Briefing: Enterprise Frontier Safeguards opens to customers of Claude-based products**

On December 17, 2026, Anthropic announced a public beta that lets companies building products on Claude offer their eligible customers zero data retention (ZDR) with Enterprise Frontier Safeguards (EFS). The combination is called EFS ZDR. Those customers can reach Anthropic's most capable models, like Claude Fable 5.2, inside the company's product, with ZDR and with automated safety monitoring that helps detect sophisticated misuse.

*What changed.* EFS ZDR previously covered only a company's internal use of Claude. Anthropic said that it had been developing EFS with over 100 customers, including a quarter of the Fortune 100, and that customers like Blitzy, Grok Build, and Harvey had been working to bring it to their own customers in private beta.

*Which products it applies to.* The offer extends to products built on the Claude Platform. Anthropic gave four examples: a coding agent, an analytics tool, a contract review tool for legal teams, and a research tool for financial teams.

*Who qualifies.* Eligibility applies on two sides, because both the company that builds on Claude and its customers need to be eligible. Anthropic said that companies eligible to offer EFS ZDR will be notified with instructions on how to get started. A company that is not yet eligible, or whose customers are not, can register interest or talk to its account team. In the meantime, those customers can use Claude's most capable models in the company's product under the default data retention policy.